Lucía uses Claude in two ways: chats in her browser for drafting proposals, and Claude Code on her laptop for maintaining her studio's website. She has pulled files from a connected app in both and has lost track of where each one lives.

With file transfers with connectors (beta), the location depends on where she was working. Files she attaches or saves in a chat or cloud session stay with that chat or session. They're retained and deleted according to Anthropic's data retention practices for consumer plans or for Team and Enterprise plans.

Files that Claude Code saves to her computer are stored on her computer, in a `connector-downloads` folder under `~/.claude/projects`. Claude Code deletes those after 30 days by default. To find the proposal brief she opens the chat; to find the website assets she looks on the laptop.